**Worked example: revising a budget workbook with Claude's Box connector**

Suppose an analyst wants to update an Excel workbook stored in Box and check it against two PDF reports. The Box connector from the Claude marketplace supports each step.

1. **Locate the material.** The analyst searches for the files from Claude. For file searches the connector lists `search_files_keyword` and `search_files_metadata`. For folders it lists `search_folders_by_name` and `list_folder_content_by_folder_id`.

2. **Set the context.** Once the workbook and reports are found, the analyst selects them or @-mentions them, which makes them context for the conversation.

3. **Question the documents together.** Box AI allows questions across documents, so the analyst asks where the two reports differ from the workbook's figures.

4. **Look at the file.** Content can be previewed beside the conversation, which keeps the workbook in view during the discussion.

5. **Request revisions.** The analyst asks Claude to change the workbook. Excel is one of four file types that the connector's listing names, alongside Word, PowerPoint and PDF. For supported files, the listing says Claude preserves details such as formulas, charts and page layout.

6. **Save the result.** New or updated files can be saved directly to Box, and Claude Docs are included among them. One condition applies here: binary file uploads and downloads require an administrator to have enabled the relevant Box MCP Server tools.